**Skill needs to fetch a file and add a dependency. Claude Code OK with that?**

*It lives in `.claude/skills/`. Both allowed?*

The fetch is fine. In Claude Code, an Agent Skill has full network access, the same as any other program on the user's computer.

Adding the dependency is acceptable when the install is local. Global package installation is discouraged in Claude Code, because it can interfere with the user's computer, so have the Skill install packages only locally.

One caution on the download: Skills that pull data from external URLs carry particular risk, since fetched content might contain malicious instructions. Also remember that neither step would carry over to the Claude API, where Skills get no network access and no runtime installs.